**"The safety data has to stay in our cloud account." What do I offer?** That line came from a customer of our platform, which is built on Claude. I'm fairly new to Enterprise Frontier Safeguards and unsure which arrangement fits.

Set them up with their own bucket and key. A customer's need to keep safety data in their own cloud account is one of the cases that this Enterprise Frontier Safeguards (EFS) option is meant for. The bucket can be in Amazon S3 or Google Cloud Storage, and the key is optional. Weigh one cost first: a customer who holds the bucket can read its Transcripts (readable copies of prompts and responses) and Safety Cases, which show part of your prompts and instructions. They might also infer text you add to requests they send.